Gareth builds a study aid for history students. It opens long online essays in a browser, and all he wants from each one is the readable wording, with no map of buttons and fields.

The Claude Messages API browser toolset offers `get_page_text` for this case. The tool returns the page's visible text content as plain text, and it prioritizes article content. It is suited to articles, documentation and other text-heavy pages, a group that includes Gareth's essays. Its input, `BrowserGetPageTextInput`, has an optional `tab_id`, and leaving that out makes the tool act on the active tab.

The `read_page` tool in the same toolset serves a different purpose. It returns a structured accessibility tree with element references for later actions, while `get_page_text` returns plain text.